Eight tools appear under the Tools heading of one Claude marketplace entry. Two have "athlete" in the name (`get_athlete_profile` and `get_athlete_zones`), and three refer to activities (`list_activities`, `get_activity_streams` and `get_activity_performance`). The remaining three are `get_club_info`, `get_gear` and `health`. This tool set belongs to Strava, the integration whose listing on claude.com offers to analyze, summarize and explore Strava data.